A retailer is moving its inventory assistant to billing through AWS. The current build talks to OpenAI-style endpoints, and it reads stock levels from an MCP server that lives on a private network with no public address.

Both pieces need attention on Claude Platform on AWS, the Anthropic-operated offering accessed through an AWS account. OpenAI-compatible API endpoints aren't currently available there, so the calls should be rewritten for Claude API endpoints such as the Messages API. MCP tunnels are missing too: the platform supports only MCP servers exposed over the public internet, which rules out the stock server as it is set up today.

The migration checklist should flag three more gaps. Fast mode, linked billing (beta) and workload authorization grants (beta) are also not currently available on Claude Platform on AWS.